**So Tome's sales assistant basically flags things like job changes and website visits, with Claude writing the outreach copy?**

That description misses what Anthropic's case study says about Tome. It calls job changes and website visits simple intent signals, and it says that Tome is moving beyond them to uncover true strategic alignment between companies and products. It also says that Tome focuses on extracting and synthesizing insights rather than just generating content. In the assistant, Claude identifies a target account's key strategic initiatives and recommends how to position the product based on them.